An independent consultant was already paying for the Claude Max plan in spring 2025 and wondered whether that subscription could also cover coding work in her terminal.

It could, starting with Claude Code 0.2.96, released on May 1, 2025. That version made Claude Code usable with a Claude Max subscription, and the release note pointed to https://claude.ai/upgrade. Before relying on it, she confirmed that her install was 0.2.96 or newer:

```bash
claude --version
```

The May 1 release named only Claude Max. Her colleague on Claude Pro gained the same option later, in version 1.0.11 (June 4, 2025), which made Claude Code usable with a Claude Pro subscription and added the `/upgrade` command for smoother switching to Claude Max plans.